**Can Claude read and write non-Latin text directly, or does everything need to pass through English first? Our forum has posts in a dozen scripts.**

No English step is needed. Claude accepts input, and generates output, in most world languages that are written with standard Unicode characters. Posts can be sent as they are, and replies can come back in the same language. This holds for the Claude models with multilingual support, such as Claude Opus 5.6 and Claude Sonnet 5.6.

Expect quality to differ from one language to the next. Widely spoken languages are where Claude is particularly strong. Languages with fewer digital resources, meaning less text available in digital form, still get meaningful capability, but performance varies, so test the languages your forum actually uses.